**Token or key: which reaches more of the Admin API?** *Claude Console organization. Short comparison, please.*

The `org:admin` OAuth token reaches further. For a Console organization it covers nearly all of Anthropic's Admin API, while an API key covers most endpoints. The token's extra reach is the OAuth-only group, which rejects API keys: service accounts, federation issuers, federation rules, and requests that create, change or delete a telemetry destination.

Neither credential covers everything. The Compliance API's Activity Feed doesn't accept the token and takes an Admin API key (`sk-ant-admin...`). The organization webhooks endpoints (`/v1/organizations/webhooks`) also refuse a token that is bound to a workspace other than the Default Workspace.